Moving a type definition to the end of `Program.cs` fixes one of the common compile errors in Anthropic C# SDK programs. When a file uses top-level statements to call the Claude API, every executable line must come before any record, class or struct. This ordering fails:

```csharp
using Anthropic;

record City(string Name);              // too early

var client = new AnthropicClient();
```

Place `City` below the final statement and the ordering problem is gone. The error code for the wrong order is CS8803.